# Troubleshooting a draft asset-comps map

These fixes come from the synthesis instructions of the asset-comps workflow in Anthropic's anthropics/life-sciences repository, where Claude writes `<workdir>/waypoints/competitive_map.md` from `waypoints/enumeration.json` and `waypoints/findings.json`. The map compares one drug, the subject asset, with competitors graded Level 1 to Level 4.

**The draft is too long.** The guide figure is about 3,500 words, not counting Sources. Removing a competitor or a cited figure is ruled out. Words are saved in three ways: paragraphs stop repeating what a table shows, Level 3 and 4 programs and minor standard-of-care drugs stay at their single bullet or row, and background the reader already knows is cut.

**A paragraph restates its table row.** If the drug has a row in the Main rivals table or a category table, the paragraph should explain what those figures mean for the subject asset. It adds only figures the row leaves out, such as durability, a subgroup or another adverse event rate. Without such a row, the paragraph holds all the figures. Programs sharing a group row in the Main rivals table are the exception, since their figures sit in their Pipeline table rows.

**An older generic has a full paragraph.** A marketed Level 2 drug that is only baseline standard of care, and that the subject asset is unlikely to be compared with or replace, becomes a 1-2 sentence bullet under "Other programs". The usual first treatment still keeps its Main rivals row. In doubtful cases the paragraph is written.

**Bullets appear in the analysis.** Search for lines opening with `-`, `*` or a number and a dot, plus a space. Outside "Other programs", Gaps and Sources, convert them into sentences or table rows, then search again until none remain.